The growth-pulse skill in Anthropic's Small Business plugin defines scope variants so that a narrow question gets a slice instead of the whole report. "How did the campaign do" returns campaign return plus the sentiment check. "How's the pipeline" returns funnel conversion and stalled deals only. "What's selling" returns product performance only, and "Are we getting reviews" returns sentiment only. "Where should I spend next month" returns channel trend and campaign return, with the three recommended actions weighted toward budget. Claude is told not to force the full pulse on a narrow question.